**What happens when Claude messages a busy session?**

*If I have Claude send a note from one Claude Desktop Code session to another that's in the middle of a task, does it interrupt? And how would I know where the note came from?*

It doesn't interrupt. Claude Code holds the message, and the receiving Claude reads it once the current work finishes. The message appears as a card labeled with the sending session's title and a link back, so its origin is always clear. The receiving Claude can reply, and Claude Code delivers that reply back the same way.

Archived sessions can't receive messages. Claude tells you whenever a message doesn't go through.